The prefix check runs on some Claude models and can reject a request that edits the system prompt or `tools` with a 400 error. A natural break in the conversation, such as the first request after a compaction, does not guarantee that the edit passes. On those models, send the change in `messages` instead, where the platform supports it. Adding, removing, or turning off tools in a message is in beta.